A script that shows a story as it is written and then reports how many output tokens it took needs three steps in the Anthropic Ruby SDK for the Claude API. Open the stream with a model, a `max_tokens` value and the messages; print each text piece; then fetch the complete message and read its usage. The calls are `client.messages.stream`, `stream.text.each` and `stream.accumulated_message`. Swapping the last two leaves the screen empty, since a consumed stream gives `stream.text` nothing to yield.

```ruby
stream = client.messages.stream(
  model: :"claude-opus-5-6",
  max_tokens: 64000,
  messages: [{ role: "user", content: "Tell a short story about a lighthouse" }]
)
stream.text.each { |text| print(text) }
message = stream.accumulated_message
puts message.usage.output_tokens
```